**Making and changing RBAC groups from Rust**

Changing an existing role-based access control (RBAC) group takes a `POST` to `/v1/organizations/rbac_groups/{rbac_group_id}`, which anthropic-sdk-rust, Anthropic's Rust SDK, exposes as `update(RbacGroupUpdateParams)`. Making a new group takes a `POST` to `/v1/organizations/rbac_groups`, exposed as `create(RbacGroupCreateParams)`. Fetching one group with `GET /v1/organizations/rbac_groups/{rbac_group_id}` is exposed as `retrieve(RbacGroupRetrieveParams)`. The result type is `BetaRbacGroup` in every case, and the methods belong to the beta resource `client.beta().organization().rbac_groups()`.

```rust
// r: RbacGroupRetrieveParams, u: RbacGroupUpdateParams
let current = client.beta().organization().rbac_groups().retrieve(r).await;
let changed = client.beta().organization().rbac_groups().update(u).await;
```